Skill metadata, meaning the name and description of each Agent Skill, competes for attention in the system prompt. With too many Skills active, Claude might fail to select the right Skill or miss relevant ones entirely. As a general guideline, an enterprise limits how many Skills are loaded simultaneously, uses its evaluation suite to measure recall accuracy as Skills are added, and stops adding when performance degrades.